Code that assumes the third result of a batch answers the third request is unreliable, since the Message Batches API makes no promise about ordering. Each result has to be paired with its request by an identifier instead of by position. That identifier should be meaningful, for example one naming the article being summarized, and it must be unique among the requests in the batch. Checking for duplicates is also a standard troubleshooting step. The field that holds it is `custom_id`.